Andrew Grimmett, Vice President of Information Security at Bandwidth, commented on inference hooks in Anthropic's August 5, 2026 announcement of the Claude Enterprise feature. "Inference hooks add a checkpoint to inspect what's flowing to Claude in real time, before the model ever sees it," he said. He added: "This lets us safely move faster on AI without giving up control." Inference hooks provides inline data loss prevention and launched in beta.